Car dealerships subscribe to a startup's tool that answers buyer questions with Claude, and every call leaves from the startup's Google Cloud project. The founder would like the retained prompts and responses to live in storage that the startup itself owns.

Enterprise Frontier Safeguards (EFS) on Claude models on Google Cloud (Google managed) does this. In EFS terms the startup is a platform, meaning a company that serves Claude to its own customers from a Google Cloud project, and the dealerships are its end customers. Once EFS is on, retained prompts and responses are stored in a Cloud Storage bucket in the platform's own project.

Two limits affect planning. EFS is in beta, a stage that Google Cloud labels Preview. It also leaves out batch prediction, so a nightly job that rewrites vehicle listings through batch prediction wouldn't be covered.